**Didn't Coinbase say Claude had already brought a billion customers into crypto?**

No, the statement was a forward-looking expectation. Varsha Mahadevan, a Senior Engineering Manager quoted on Anthropic's customer support solutions page, said: "We think Claude will help Coinbase build solutions for different customer segments and bring a billion customers to the crypto economy." The wording "we think" and "will help" marks it as a belief about the future. The billion figure is what Mahadevan expects Claude to help Coinbase reach, alongside building solutions for different customer segments, and it is not a reported result.